**Design note: splitting finding from filtering in a Claude Opus 4.8 code reviewer**

A code-review pipeline does two jobs. Finding means surfacing candidate bugs. Filtering means deciding which candidates are confident and serious enough to show. With Claude Opus 4.8, moving confidence filtering out of the finding step often helps, so this design gives each job its own stage.

The finding stage uses this prompt:

```text
Report every issue you find, including ones you are uncertain about or consider low-severity. Do not filter for importance or confidence at this stage - a separate verification step will do that. Your goal here is coverage: it is better to surface a finding that later gets filtered out than to silently drop a real bug. For each finding, include your confidence level and an estimated severity so a downstream filter can rank them.
```

Each sentence has a purpose. The first two remove any reason to hold back uncertain or minor issues. The third states the trade-off outright: a finding discarded later is preferable to a real bug that never appears. The last asks for a confidence level and an estimated severity per finding, which gives the downstream filter something to rank by.

Whenever a harness contains a separate verification, deduplication, or ranking stage, the finding prompt should tell Claude Opus 4.8 explicitly that coverage, not filtering, is its job at that point. A team that has not built the later stage can still use the prompt as written.

Some products want the model to filter its own findings in one pass. For those, the prompt needs a concrete reporting threshold, such as bugs that could cause incorrect behavior, a test failure, or a misleading result. A qualitative word like "important" should be avoided.